Users who learned the earlier skill names do not have to relearn them. Nine carry over: `create-an-asset`, `competitive-intelligence`, `pipeline-review`, `draft-outreach`, `daily-briefing`, `call-prep`, `forecast`, `call-summary` and `account-research`. Each retains its name while being rebuilt on top of the newly added skills. This continuity is part of version 2.0 of the Sales plugin, which Anthropic hosts in anthropics/knowledge-work-plugins.